**Toggle Focus View and Focus Last Message**

**Toggle Focus View**, in the Claude Code VS Code extension from v2.1.221, hides or shows tool activity in the conversation. Its shortcut is `Ctrl+Option+F` on Mac and `Ctrl+Alt+F` on Windows and Linux, and the shortcut requires a visible chat panel. **Focus Last Message**, from extension v2.1.268, moves keyboard focus to the chat panel's newest message or to a waiting permission prompt.